A proof-checking app for university students stores Claude's reasoning alongside each answer. Its developer wants to size a follow-up request before sending it. Claude's token counting endpoint accepts such conversations: pass the `thinking` parameter, and give the assistant turn a `thinking` block (reasoning text plus its `signature`) followed by a `text` block. In Python with `claude-opus-5-6`:

```python
client = anthropic.Anthropic()

response = client.messages.count_tokens(
    model="claude-opus-5-6",
    thinking={"type": "adaptive"},
    messages=[
        {"role": "user", "content": "Are there an infinite number of prime numbers such that n mod 4 == 3?"},
        {
            "role": "assistant",
            "content": [
                {
                    "type": "thinking",
                    "thinking": "This is a nice number theory question. Let's think about it step by step...",
                    "signature": "EuYBCkQYAiJAgCs1le6/Pol5Z4/JMomVOouGrWdhYNsH3ukzUECbB6iWrSQtsQuRHJID6lWV...",
                },
                {"type": "text", "text": "Yes, there are infinitely many prime numbers p such that p mod 4 = 3..."},
            ],
        },
        {"role": "user", "content": "Can you write a formal proof?"},
    ],
)
print(response.json())
```

The response is a single total in the form `{ "input_tokens": 88 }`. That number is an estimate of the input tokens the request would use when the message is created.